Lena, the only IT administrator at a logistics company, is told that the finance staff want to work with their spending data from Claude. She expects another round of generating secret tokens and handing them out, and she asks what setup is really involved. For the Payhawk plugin for Claude there are two points. First, it requires an active Payhawk account, so it is of no use without one. Second, users connect with their Payhawk login via OAuth, a sign-in-based way of granting access, and there are no API keys to manage. Lena can tell her colleagues to add the plugin from the Claude marketplace listing and sign in with their Payhawk credentials.